`report-spec.md` is the report specification in the Claude Security plugin for Claude Code, stored at `plugins/claude-security/skills/claude-security/specs/report-spec.md` in the GitHub repository anthropics/claude-plugins-official. Its audience is the Security Lead, the agent that assembles a report from the findings the scan workflow returns. That agent writes `CLAUDE-SECURITY-RESULTS.md` as the delivery step of the scan job. A comment at the top of the file limits when it is read: "Load this file only when a scan reaches delivery."